`MemoryToolHandler` is the class that the Claude Cookbook memory notebook uses as its client-side handler for Claude's memory tool, the file-based tool through which Claude records what it learns for future conversations. The notebook's Python code imports the class from `memory_tool` and creates it with `base_path="./demo_memory"`. The conversation helpers come from a separate module, `memory_demo.demo_helpers`.

```python
from memory_demo.demo_helpers import (
    run_conversation_loop,
    run_conversation_turn,
    print_context_management_info,
)
from memory_tool import MemoryToolHandler

memory = MemoryToolHandler(base_path="./demo_memory")
```